**Writing a Python helper for the Claude Messages API. `response.diagnostics` is `None` on follow-up turns. Success or failure?**

That value alone doesn't settle it. With cache diagnostics, a `null` result on a turn that sent a real `previous_message_id` (the prior response's `id`) means no divergence was found, and the cache read count supplies the rest. A high `usage.cache_read_input_tokens` is a prompt cache hit. A low or zero count means your requests matched but there was no cache entry to read. Log the number whenever the field is `None`:

```python
if prev_id is not None and response.diagnostics is None:
    print(response.usage.cache_read_input_tokens)
```

Here `prev_id` is the value you passed as `previous_message_id`. The check matters, since `diagnostics` is also `null` on a first turn and on requests that omit the object.